**Q: Does `--dangerously-skip-permissions` work with `claude agents`? I want background sessions that never stop to ask.**

It does. For Claude Code's agent view (research preview), the flag is shorthand for `--permission-mode bypassPermissions`, so these two commands are equivalent:

```bash
claude agents --dangerously-skip-permissions
claude agents --permission-mode bypassPermissions
```

A background session started in `bypassPermissions` mode needs your acceptance of the bypass disclaimer on record, because that mode lets a session you aren't watching act without approval. If you haven't accepted the disclaimer before, passing either flag shows it. Accepting applies `bypassPermissions` to the sessions you launch from that view. The shorthand matches the top-level CLI flag of the same name.